`$ANTHROPIC_AUTH_TOKEN` holds the access token that cURL requests use when setting up customer-owned storage, the Enterprise Frontier Safeguards (beta) feature of Claude Platform that keeps Sealed Safety Data in your own Google Cloud Storage bucket. The token must have the `org:admin` scope and belong to an account with the admin role. Each Admin API request reads the variable and sends its value in the `authorization: Bearer` header:

```bash
-H "authorization: Bearer $ANTHROPIC_AUTH_TOKEN"
```